**Claude availability in Central and East Africa**

Claude can be accessed in sixteen countries of Central and East Africa: Burundi, Cameroon, Chad, Comoros, Congo (Brazzaville), Djibouti, Equatorial Guinea, Gabon, Kenya, Madagascar, Mauritius, Rwanda, São Tomé and Príncipe, Seychelles, Tanzania and Uganda. Anthropic names them on its list of supported locations in the Claude Help Center.